A platform engineer has moved to a 1M model in Claude Code. She preferred the earlier point at which long conversations were shortened automatically, and she asks whether it can be restored.

It can. Compacting replaces a conversation with a shorter one, and auto-compact is the safety net that does so automatically. Lydia Hallie's article "Maximizing the value of your Claude Code sessions", dated August 14, 2026, says that someone on a 1M model who would rather have that safety net where it used to be can put it back with this command:

```
/autocompact 200k
```

The command needs Claude Code v2.1.221 or later, so she should confirm her version first. The tip belongs to the article's broader advice to keep a session's context short and relevant, since every turn re-reads all the turns before it.